Once an app has an eval, a team may want repeated rounds of improvement measured against it, including changes to an agent's system prompt. Anthropic's set of Claude API skills includes one that can do this kind of iteration, provided the eval already exists. Its command is `/claude-api hillclimb`, and Anthropic's migration kit for moving multi-agent systems to a single agent loop chains it with three other skills.